A community college instructor who runs a weekend coding club wants real examples of what individual builders have made with Claude Code, ideally outside the usual web apps. Anthropic's article of June 15, 2026, "Meet the winners of the Built with Opus 4.7 Claude Code hackathon," gives her a set of them. The hackathon was virtual, and Anthropic interviewed its winners about their projects, which tackled medical training, electronics repair, computer science education, interactive play, home repair and factory maintenance.

The top three places give her a starting list. First place went to Medkit, built by Bedirhan Keskin, which simulates patient encounters for medical trainees. Second place went to Wrench Board, built by Alexis Chapellier, which helps technicians with complex electronics repairs. Third place went to Maieutic, built by Paula Vásquez-Henríquez, a coding environment for students.